**A capitalization trap when copying Zoom's Layers config**

Anyone copying a configuration example from the official guide for the Zoom Apps SDK's Layers API should check one letter. The Zoom plugin in anthropics/knowledge-work-plugins warns, in its Layers API reference, that one of the guide's config examples uses a lowercase "v" where the real method name has a capital. The capability entry ought to match the method, so the lowercase spelling below should be replaced by the camelCase `clearWebView`.

```javascript
'clearWebview'  // as in one official config example
'clearWebView'  // use this: matches the method name
```